**New here. Is an Inference hooks integration a script that calls the Claude API, and what do I install to check signatures?**

The direction is reversed: Anthropic calls you. An Inference hooks integration, available only to Claude Enterprise organizations, is an AI security server, meaning a long-running HTTPS service that receives signed requests and returns allow or deny verdicts. It isn't a one-shot request.

For signature checks you have two routes. Where a language's standard library includes HMAC, no other library is needed, and Python can do it with these imports alone:

```python
import base64
import hashlib
import hmac
import time
```

Alternatively, because the signatures follow the Standard Webhooks specification, you can use one of the verification libraries which that project publishes for most languages.